Lazy consensus is the first decision step in a Model Context Protocol (MCP) working group. A proposal is announced with a clear deadline, at least 5 days for minor items and at least 10 days for significant items. Silence is consent, so the proposal is accepted if no block is raised by the deadline. Any WG Member, meaning a sustained contributor who holds the group's member tier, may block with a documented objection. That objection must propose alternatives or clear criteria for resolution.